**Q: Trying to understand the object model in Claude Managed Agents. Does the environment belong to the agent, like a child resource?**

No, they are separate configs. The agent config holds the tools, skills, model and system prompt. The environment config describes the sandbox where tools execute. A session is one run that uses both.

Environments are shared across agents, so a code-review agent and a changelog agent could run in the same one. When you add an agent, check for an existing environment before creating another. Make sure its networking suits the new job, though. Under `limited` networking, for example, a newly declared MCP server needs `allow_mcp_servers: true` or its domain in `allowed_hosts`, or session creation fails with a 400.